A coding agent usually needs to open files, produce code and look things up online. The Claude Managed Agents beta packages those abilities, and others, so that they don't have to be defined one by one as custom tools. They run under the `always_allow` permission policy if no other policy is configured. The agent's `tools` field, which can also hold MCP tools and custom tools, turns them on through `{"type": "agent_toolset_20260401"}`.